`publicInternet` is the only `egress.mode` that the `cma-sandboxes` Helm chart offers for Claude Managed Agents sandboxes on platforms other than GKE, meaning `eks` and `generic`. In this mode the `cma-sandbox-internet` policy allows outbound IPv4 traffic except to blocked ranges. Adding a NetworkPolicy of your own cannot narrow that allowance, because Kubernetes lets traffic through as soon as any policy allows it.